**Q: Can a Claude Code status line report prompt cache stats, and does that depend on which provider I use? I run lots of subagents too.**

The status line JSON has a `prompt_cache` object that summarizes how your session's main conversation is using the prompt cache. Claude Code builds it from the cache token counts in the API's responses, so it works on every provider. You need Claude Code v2.1.251 or later, and the object appears only after the main conversation's first API response, so handle its absence early on.

Your subagents won't show up in it: Claude Code leaves subagent requests out of these statistics.